A retention check came first for organizations that use zero data retention (ZDR) or a cloud platform and wanted one of the models launched on December 21, 2026. That model needs data retained for 30 days, unless the organization is eligible for ZDR with it. It was available through Claude in Microsoft Foundry, both variants of Claude Models on Google Cloud (Anthropic managed and Google managed), Claude Platform on AWS, Amazon Bedrock (`bedrock-runtime`), and the Claude API. The model in question is Claude Opus 5.6, with the ID `claude-opus-5-6`.